Sessions that refuse to start once self-hosted Claude Managed Agents is past 0.17.0 can often be traced to the agent's definition. Look at skills first: if a coordinator names a skill's newest version by number while a subagent says `latest`, the two don't match. Use a single value everywhere and have the coordinator reference the subagents you updated. Next look at the agent's custom tools, because one whose name starts with the prefix `ant__` is enough to keep that agent from starting sessions.